Support messages for a freelance developer's hiking-guide helper disagree with each other. Tour operators use it on claude.ai, where it looks up trail closures online before formatting a handout. One operator gets current closures, while another reports that the lookup step never completes.

The helper is a custom Agent Skill, a package of instructions and scripts that Claude uses when relevant. On claude.ai, a Skill's network access varies. User or admin settings determine it, and the result can be full, partial or no access. The same Skill can therefore reach the closure site in one account and be cut off in another.

The developer asks the second operator to check those settings, or to ask an admin, and points to the support article "Create and edit files with Claude" for details. She also edits the Skill's instructions so that it asks for pasted closure text when the lookup is unavailable.